Guitar teachers configure their own lesson-planning assistant, so the shape of each request to Claude differs from studio to studio. The Go developer behind it wants repeated content reused but is tired of working out, for every configuration, which piece is the right one to flag.

The Claude Go SDK can make that choice. Prompt caching is controlled by a marker called `CacheControl`, which can be set on an individual block such as the last `anthropic.TextBlockParam` in `System`. `MessageNewParams` also has its own top-level `CacheControl` field, alongside `Model`, `MaxTokens` and `Messages`. When that field is set, the marker is placed automatically on the last cacheable block of the request.

Setting it once where the params are built removes the per-studio decision. The developer can confirm the result by reading `resp.Usage.CacheCreationInputTokens` and `resp.Usage.CacheReadInputTokens`.